**Route map for a curl job that manages Workload Identity Federation**

Some automation calls the Claude Admin API with curl and no SDK. Such a job can still manage Workload Identity Federation (WIF) once someone has created an `org:admin` federation rule for it in the Claude Console. The job exchanges its JWT for a short-lived `org:admin` token and keeps the minted token in `ANTHROPIC_AUTH_TOKEN`. It then reaches the final bootstrap step, which is managing issuers and workspace-scoped rules through the API. An SDK or `ant` CLI workload reaches the same step with its configured federated client.

Every call sends the token in the `authorization: Bearer` header, plus the API version header. An Admin API key in `x-api-key` does not work on these routes, so key-based snippets from other Admin API tasks cannot be reused.

The paths below sit on `https://api.anthropic.com`.

| Purpose | Method | Path |
| --- | --- | --- |
| Read or update a service account | `GET`, `POST` | `/v1/organizations/service_accounts/{service_account_id}` |
| Read or add workspace memberships | `GET`, `POST` | `/v1/organizations/service_accounts/{service_account_id}/workspaces` |
| Remove one membership | `DELETE` | `/v1/organizations/service_accounts/{service_account_id}/workspaces/{workspace_id}` |
| Read or update an issuer | `GET`, `POST` | `/v1/organizations/federation_issuers/{issuer_id}` |

Updates to both resource types use `POST`. Among the membership calls, only `DELETE` puts the workspace ID in the path.

Two limits apply to the job. A federated token acts as a service account and cannot perform every operation that a user's token can. Issuer updates also have a restriction that binds any OAuth caller: if the issuer backs a rule whose `oauth_scope` is anything other than `workspace:developer` or `workspace:inference`, the caller cannot update that issuer. An issuer behind an `org:admin` rule falls under this limit.